Two services at a freight insurer let Claude pay out claims, one written in C# and one in Go, and an adjuster must sign off on each payment. Both teams tried to intercept the payout from the outer loop, and in testing the money moved regardless.

Both services use the Claude API's SDK tool runner (beta), which executes tool functions automatically. In these two languages the approval gate has to live inside the tool:

- **C#:** `runner.PushMessages(...)` does not stop the function. Ask for sign-off in the tool's `Run` method and, on refusal, return a "user declined" result without paying.
- **Go:** `AppendMessages` does not take over from the loop. Ask for sign-off in the tool's handler and return the same kind of result.

Writing a manual agentic loop, the recommended approach for human-in-the-loop approval, is the alternative to gating in the tool.